At any moment, a user in a Claude Enterprise organization can delete a scheduled task, and the sessions that its runs started go with it, beyond recovery through the Compliance API. Waiting until a transcript is needed can therefore be too late. The safeguard is to export the required session transcripts through the Compliance API on a regular schedule.